**How does an app with no secret prove who it is?**

*I'm new to iOS security, so bear with me. If my app holds no API key, why would Anthropic trust it, and what happens when its token runs out?*

Trust comes from Apple's App Attest service. With `.appAttest` in Claude for Foundation Models (a beta Swift package for the OS 27 betas), each installation proves it is a genuine, unmodified build of the app you registered. When the app first uses Claude on a device, it asks Anthropic for a challenge, attests the device using `DCAppAttestService`, and swaps the verified attestation for a short-lived access token. Usage on that token is billed to your workspace.

Expiry needs no handling from you. The package runs the whole sequence and fetches replacement tokens automatically, so your project contains no attestation code. It does require a physical device.